Whenever her company's finance system issues a new job code, integration engineer Priyanka retypes it into Claude by hand. She wants a script to do it, and ideally to create the matching project too.

The Admin API covers part of that for project tags, the beta feature on Claude Enterprise plans that labels projects with codes. It can list tags, add values to a tag's list, and set a project's tags. It can't create tags, archive values, or create projects. Her script can therefore push new codes onto an existing tag's list, while the tag and the project must be created outside this API.

She needs a key with the `read:project_tags` and `write:project_tags` scopes, which the Primary Owner creates in Organization settings > Organization > API. The API is in beta, so paths and names may change.